Discernment is the set of behaviors around evaluating what Claude gives you back. Anthropic's AI Fluency Index found that it develops very differently from the skills used to shape Claude's output. Discernment does not grow with tenure, and it does not transfer from familiarity with features. It has to be taught deliberately and repeatedly. If an organization has limited time for Claude training, Discernment is where that time should be concentrated.